**I deployed `sshHostCommands`. How do I tell whether it worked?**

*First rollout. What should I look for in Claude Desktop?*

Open the environment selector on a test computer and look under **SSH** or **Other machines**. An item carrying your entry's name, such as **Create Dev box**, means users can pick it to create a machine and connect. A gray item explains itself when you hover over it. If nothing is listed, check these:

- The key is in Claude Code's MDM policy or managed settings file on that computer, since Desktop ignores it in server-managed settings.
- Local sessions are on.
- `sshHostAllowlist` isn't empty.
- The computer meets the version and account requirements that the settings reference gives for `sshHostCommands`.